Halfway through a getting-started walkthrough, a developer at a cinema chain stops at the sign-up step. Her company's showtime planner uses Claude Models on Google Cloud (Anthropic managed), and the instructions in front of her begin with creating a Claude Console account.

She is reading the quickstart for Claude Managed Agents, the beta feature for autonomous agents, whose examples use the Claude API. On her platform, those setup steps are replaced. She should follow the setup steps for Claude Models on Google Cloud (Anthropic managed), read that platform's "Making requests" guidance next, and then adapt the quickstart's examples to match.

A colleague on Claude Platform on AWS would do the equivalent: that platform's own setup steps first, its "Making requests" guidance second, and the Claude API examples adjusted rather than copied as written.